**Enforcement in the harness**

In a commerce agent, the harness is the code around the model that runs its tools and controls their effects. Anthropic's guide to commerce agents, published September 2, 2026, holds that safe behavior begins in the prompt but cannot be enforced there. Its reasoning is that commerce failures are financial and often irreversible, and that a prompt rule is "one injection or one bad sample away from being skipped." The guide's rules therefore live in code, apply to both the consumer and the merchant agent, and are defined once so that every runtime shares them.

The first rule is titled "The model stages; a person or a policy applies." No tool call by the model moves money or changes the business. Order placement, payments, refunds, price changes, and campaign launches each finish in an action that the harness controls.

For shoppers the protection is structural. The checkout tool draws the cart with a button for placing the order, and the backend interface available to the agent contains no charge method.

For merchants, each write tool yields a staged change carrying a server-generated ID. The `apply_change` call succeeds only once that ID has been approved on a real surface: a button in the operator's portal, a CLI confirmation, or the platform's own tool-approval prompt when the agent runs on Managed Agents. Guardrails are checked again at apply time against the limits then current, and approval goes through the maker-checker flow the business already uses for that kind of change.

Regulated wording is divided in a similar way. For fees and disclosures, the model picks the product to disclose and the server supplies every word from approved copy. Those fee fields also sit on the merchant agent's protected list, so neither side can change or paraphrase them, and evals compare the rendered strings byte for byte.